A developer building a contract-comparison product has seen the `Workflow` tool in Claude Code and wants the product's own hosted agent to fan work out similarly. Searching for a tool to add to the agent turns up nothing that fits.

The names overlap, but the features differ. Claude Code's dynamic workflows are its `Workflow` tool. Dynamic workflows in Claude Managed Agents (beta) are a setting in the agent's top-level `multiagent` field, letting it write programs that the server runs in the background across many agents. With the Python SDK, outside Amazon Bedrock:

```python
agent = client.beta.agents.create(
    name="Contract comparer",
    model="claude-opus-5-6",
    system="You compare contracts. For many contracts, start a workflow run that reviews them in parallel.",
    multiagent={"type": "multiagent_20261001", "workflows": {"type": "enabled"}},
)
```

The `system` line tells the agent when to start a run. Its sessions need a budget, because every agent in a run uses tokens.